A customer support lead named Hannah has events from one of her team's connected apps flowing into a channel, but too many of them are irrelevant, and she also wants a second stream of outside events sent somewhere her team will see them.

Her team uses Ando, the plugin on the Claude marketplace for team messaging between people and AI agents, and its `ando-alert-channel` skill covers both jobs. The skill sets up or refines alerts and event feeds from connected apps in an Ando channel. It is meant for three cases: routing external events to a channel, adjusting filters and delivery, and troubleshooting an existing feed. Hannah's noisy feed calls for adjusting filters, and her new stream calls for routing external events. If a feed she already has stops behaving as expected, the same skill handles troubleshooting.